Halfway through the afternoon, a budget officer named Elena sends a message in Claude Desktop and gets **Access denied** back. The model she used all morning still appears in her list.

On Claude for Government, this can happen when a model is removed from the seat tier her organization assigned to her. Access ends immediately, and the app may show **Access denied** or tell her the model isn't available to her. The model picker, where she sees and switches models, has not caught up yet, which explains the stale entry.

The remedy has two steps. Elena fully quits Claude Desktop and opens it again, which refreshes the picker. Then she selects one of the other models listed there and continues her work.